If the self-hosted Agent Proxy is stopped, Claude Code sessions on the self-hosted runners pointed at it do not start. This is the expected behavior of a finished setup, in which sessions reach their allowed hosts through the proxy. The one exception is set on the runner, not on the proxy: a runner is exempt when it sets `SELF_HOSTED_RUNNER_SKIP_AGENT_PROXY_CHECK=1`. The Agent Proxy is in public beta.